# The Meeting.ai Connector for Claude: An Overview

Meeting.ai appears in the Claude marketplace as a connector, meaning a link between Claude and a user's account on another service. Its listing sums up the purpose in one line: "Record, read, and share your meeting notes with Claude."

## What Claude receives

After a user connects Claude to a Meeting.ai account, three kinds of meeting material become available to Claude: meeting summaries, transcripts, and visual notes. The Meeting.ai listing gives a reason for supplying this material. It claims that when Claude has meeting notes as context, it can complete tasks accurately on the basis of what the user's meetings decided.

## What Claude cannot see

The connected account sets the boundary. Claude sees only those meeting notes that the user's own Meeting.ai account is able to access, so a note that lies beyond the account's reach also lies beyond Claude's.

## How the tools are distributed

The connector supplies 17 tools. Each tool name begins with a prefix, and the prefixes sort the tools into four groups:

| Prefix | Number of tools |
|---|---|
| contacts | 2 |
| drive | 3 |
| meetings | 10 |
| workspace | 2 |

The meetings group is by far the largest, holding ten of the seventeen tools. Drive follows with three, and contacts and workspace have two each.